**`/.well-known/openid-configuration` and the other JWKS tests**

`<jwks.discovery_base or issuer_url>/.well-known/openid-configuration` is the document to fetch when testing a Workload Identity Federation issuer on Claude Platform that uses `discovery` mode. Request it over public HTTPS on port 443 and confirm that its `jwks_uri` resolves. The other two modes for obtaining the JWKS, the issuer's public key set, have their own tests. With `explicit_url`, fetch the JWKS URL itself. With `inline`, verify that the issuer hasn't rotated its signing key since you registered the keys.